**Redaction does not reach the working model**

Redaction in Claude Managed Agents (beta, `managed-agents-2026-04-01`) replaces an advisor model's output with placeholder blocks in the events that the developer reads. Its effect stops there. The working model, meaning the agent's own model that called the advisor tool, reads the advice in full whether or not the developer's view is redacted. An agent that consults its advisor while drafting a refunds API design, for instance, can still improve the design with that feedback, even though the event stream shows only placeholders for the advice.